**Mutations in the Linear GraphQL API**

Mutations, the write operations of the Linear GraphQL API, take an `input` object and return `{ success, lastSyncId, <object> }`, where `<object>` stands for the object that the mutation returns. The linear-api skill's reference in the anthropics/claude-tag-plugins repository adds an instruction to this description: "Always check `success`." A call to `issueCreate` shows the pattern.

```graphql
issueCreate(input: { teamId: "...", title: "..." }) {
  success
  lastSyncId
}
```